An escape room design tool shows Claude's reasoning beside each puzzle. At the bottom of the reasoning pane, a long run of random-looking characters keeps appearing, because the developer appends every fragment of the block to the display.

A streamed thinking block in the Messages API receives two kinds of delta. `thinking_delta` events carry the text of the block's `thinking` field. Just before `content_block_stop`, a `signature_delta` event carries the signature that the API uses to verify the block's integrity:

```sse
event: content_block_delta
data: {"type": "content_block_delta", "index": 0, "delta": {"type": "signature_delta", "signature": "EqQBCgIYAhIM1gbcDa9GJwZA2b3hGgxBdjrkzLoky3dl1pkiMOYds..."}}
```

The pane should render only the `thinking` values and keep `signature` separate from that text. How much text the `thinking_delta` events hold depends on the thinking display setting, and under `"omitted"` they hold none.